After ten days of hiking, a bakery owner glances at the custom panel that Claude made for her phone and finds that its information is old. She has not opened the Claude app since before the trip. It used to stay current even with the app closed, so she wonders what broke.

The likely cause is a rule of Claude's Home Screen widgets. As Anthropic described the beta on December 14, 2026, widgets continue to update when the Claude app is closed, usually refreshing every 15 to 60 minutes. If the user doesn't open the app for seven days, however, updates from Claude and from the connected app pause.

The pause lasts until the app is opened again, so her fix is to open the Claude app.